**Code review: pruning old reminders in a Claude Fable 5.1 agent loop (Python)**

The change under review belongs to an agent that calls `claude-fable-5-1` through the Claude API. After each round of tool results, the loop adds a turn-scoped system message, meaning a `role: "system"` entry carrying `clear_at: "next_user_message"` (beta, header `mid-conversation-system-clear-at-2026-08-21`). `BATCH_NUDGE` holds a sentence asking the model to request independent tools together. To save tokens, the author strips the previous copies first:

```python
messages.append({"role": "assistant", "content": response.content})
messages = [m for m in messages if m["role"] != "system"]
messages.append({"role": "user", "content": tool_results})
messages.append(
    {"role": "system", "content": BATCH_NUDGE, "clear_at": "next_user_message"}
)
```

**Line 1 is correct.** The assistant turn goes back exactly as the API returned it, with its thinking blocks.

**Line 2 should be removed, for two reasons.** It saves nothing: the API already clears older turn-scoped copies once a later user message exists, and a cleared copy is invisible to the model and costs no input tokens. It also does harm. Removing one of those messages counts as editing earlier turns, and that invalidates the thinking blocks that came after it. Rewriting an old copy has the same effect as deleting it.

**The remaining lines are correct.** The user turn holds only tool results, and a fresh reminder follows.

Requested version:

```python
messages.append({"role": "assistant", "content": response.content})
messages.append({"role": "user", "content": tool_results})
messages.append(
    {"role": "system", "content": BATCH_NUDGE, "clear_at": "next_user_message"}
)
```

The array now accumulates one system entry per round, each left untouched, while the model reads only the newest.